**Q: We keep a weekly list of filings that each need a verdict by the end of the week. Best way to hand that to Claude Tag?**

Point it at two things in your Slack message: the list, and the folder where the filings live.

```text
@Claude work through this week's filing list in the shared folder. For each item, find the matching filing, check it against the list's criteria, and post its status and what's missing.
```

Naming both the list and the folder scopes the search to the documents that matter. Claude reads them from the channel's knowledge and docs connection, such as Google Drive, Notion, or Confluence, and posts its findings in the thread. Read those findings before acting on them, and ask Claude to show its work if one needs checking.